**`path` in `input_transformations` entries**

`path` is a string on every `thinking_dropped` and `thinking_mismatch_allowed` entry in the beta Messages API's `input_transformations` array (header `anthropic-beta: thinking-binding-controls-2026-08-01`). It points to the affected block using the form `messages.{i}.content.{j}`. The index `i` refers to the `messages` array you sent, and `j` refers to that message's `content` array. Error messages locate blocks in the same form.

```json
{"type": "thinking_dropped", "path": "messages.1.content.0", "reason": "prefix_binding_mismatch"}
```